The release checklist at a genealogy website says every dependency must be locked to an exact version. Its family-history narrator calls `claude-opus-4-8` on the Claude API, and the engineer signing off leaves the box unticked because that name has no date and looks loose to her.

She can tick it. From the Claude 4.6 generation onward, the dateless ID is the canonical model ID of its release. `claude-opus-4-8` maps to a single, fixed snapshot of Claude Opus 4.8, and the underlying model remains constant for the lifetime of that ID. Nothing has to be appended to pin it.

Her caution does fit an older case. A short name like `claude-haiku-4-5` is an alias that follows the most recent dated snapshot of its minor version. The pin on `claude-opus-4-8` covers the model's weights, while the serving infrastructure around the model can still change over time.